**An uncommon mismatch in schema-bound batch replies**

A team classifies support tickets through Claude's Message Batches API and relies on structured outputs so that each reply follows a schema. Treating every `succeeded` result as schema-valid would be a mistake, because a reply might, rarely, fail to match. For models later than Claude 5.5, there is a signal that can reveal when the mismatch occurred. That signal is the message's stop reason, which should be checked before the result is used.